Advertisers keep writing to Dana's review desk asking which part of "paragraph 1.1" their creative failed. The paragraph makes three separate demands, and her home-made checker reports only the paragraph number.

The Claude Cookbook guide "Content policy enforcement with Claude" (Python, published August 13, 2026) handles this when Claude compiles prose into JSON rules, because its compiler prompt says that several requirements become several rules. The guide's synthetic alcohol clause 1.1 requires 21+ targeting, requires a responsible-drinking message, and bars depicting anyone who appears to be under 25. In the sample compile it became three rules with lettered ids:

```
1.1a_alcohol_targeting_21
1.1b_alcohol_responsible_message
1.1c_alcohol_no_under_25
```

The rule engine evaluates each rule separately and names the ones that fired, so Dana could point to the specific requirement. The clause is invented for illustration and does not represent real advertising requirements.